Airwallex's plugin for Claude has a role for people building on Airwallex as well as for people managing an account. Its Claude marketplace listing says the plugin helps users build and debug their integration by connecting Airwallex's documentation to Claude. With that documentation connected, the listing states, Claude is able to implement integration best practices.